**Q: I saw `WithRawResponse` mentioned for the Anthropic C# SDK, but I'm using the Foundry client. Does it work there too, and since when?**

Yes. Support for `WithRawResponse` in the Foundry client came with version 0.4.0 of `Anthropic.Foundry`, the Foundry package of the Anthropic C# SDK, which was released on 2026-01-14. It was the one feature reported for that version. If `WithRawResponse` isn't working with your Foundry client, look at the package version first: 0.3.0 (2026-01-06), 0.2.0 and 0.1.0 all came out before the Foundry client supported it, and moving to 0.4.0 is the minimum step.